The Unity Reference Map is a file in the Video SDK skill of the partner-built Zoom plugin for Claude, which lives in the anthropics/knowledge-work-plugins GitHub repository. It lists two documentation anchors for the Zoom Video SDK for Unity. One is the integration docs, at https://developers.zoom.us/docs/video-sdk/unity/. The other is the API reference index, at https://marketplacefront.zoom.us/sdk/custom/unity/index.html.